**Runbook: inspecting a quiet Managed Agents session from PHP**

Use this procedure when a Claude Managed Agents session shows no progress and you want to know whether it is waiting on your application.

**Step 1. Print the event log.** The PHP SDK's list call, combined with `pagingEachItem()`, yields a session's events one by one:

```php
foreach ($client->beta->sessions->events->list($session->id)->pagingEachItem() as $event) {
    echo "{$event->type}: {$event->id}\n";
}
```

This is the polling form. The identical call loads history when a client reconnects to the stream.

**Step 2. Look for unanswered permission requests.** A tool call evaluated as `ask` is paused until it receives a decision. If the log holds such a call with no confirmation and no result after it, the decision is still owed, even though the call never appeared on your current live stream. Send it:

```php
use Anthropic\Beta\Sessions\Events\ManagedAgentsUserToolConfirmationEventParams;

$client->beta->sessions->events->send(
    $session->id,
    events: [
        ManagedAgentsUserToolConfirmationEventParams::with(
            result: 'deny',
            toolUseID: $event->id,
        ),
    ],
);
```

Here `$event` is the paused call. Use `'allow'` when a person or your own rule approves it, and `'deny'` for unattended runs. The snippet assumes PHP SDK 1.0.0 or later.

**Step 3. Check custom tool calls.** A custom tool is one whose result your own code supplies. Its calls appear as `agent.custom_tool_use` events and are answered with a `user.custom_tool_result` event through `$client->beta->sessions->events->send($session->id, events: [...])`. The event's `evaluated_permission` decides what you may do:

- `ask`: confirm first, and run the tool only afterwards.
- `deny`: do not run the tool and do not send a result.